# Decision guide: does my MCP change need a SEP?

Contributors to the Model Context Protocol (MCP) have three routes for a change: a Specification Enhancement Proposal (SEP, a design document with rationale), an ordinary pull request, or the amendment procedure. Work through the questions in order.

**1. Are you amending the governance document itself?** Follow the amendment procedure. The SEP process does not apply.

**2. Is the change one of these?** If so, write a SEP.
- A protocol feature or method that is new, changed or removed, such as a new RPC method, a new capability negotiation field, or a change to a transport
- Anything that breaks backward compatibility
- A change to message formats or schema structure
- An interoperability convention supported outside the core specification
- A governance or process change
- A controversial change or one with several plausible designs, for example a change to how authorization works

**3. Is it smaller maintenance?** Bug fixes, clarifications, editorial changes, tests, new examples for existing features, and schema fixes that leave behavior unchanged go in an ordinary pull request.

**4. Still unsure?** Ask in the MCP Discord before writing.

**If a SEP is needed, pick its type.** Choose Standards Track for a new protocol feature or implementation, or for an interoperability standard supported outside the core specification. Choose Informational for a design issue or community guidance that adds no feature, Process for a process around MCP or a change to one, and Extensions Track for a protocol extension. An Extensions Track SEP goes through the same review and acceptance as Standards Track. The first accepted one moves the extension to Beta, and a second moves it to Stable.